**Q: My Python code calls `client.messages.create` everywhere. If I add the refusal fallback middleware, is that the call it's meant for?**

The calls that it handles are the beta ones. Claude's client-side fallback, the SDK middleware that retries a refused request on models you list, is itself in beta, and it handles calls to the SDK's beta Messages methods. In the Python SDK, use `client.beta.messages.create` for ordinary requests and `client.beta.messages.stream` for streamed ones. On a client created with `BetaRefusalFallbackMiddleware`, a covered request looks like this:

```python
response = client.beta.messages.create(
    model="claude-opus-5-5",
    max_tokens=1024,
    messages=[{"role": "user", "content": "How do I prevent buffer overflows in C?"}],
)
```

Move any request that should get a fallback to the `client.beta.messages` methods.